**Q: What categories does Anthropic's marketing-claims-review skill use to sort ad copy?**

There are five: vague or subjective claims, specific factual claims, comparative claims, implied claims and absolute claims. The skill belongs to the product-legal plugin in Anthropic's claude-for-legal repository on GitHub, and it presents these categories as structural patterns that a reviewer should be able to recognize.

Placing a phrase in a category does not settle whether it is actionable. According to the skill, that turns on three things: the rule currently operative in the applicable jurisdiction, the specific substantiation available, and the audience. Claude is told to research those before reaching a conclusion.